A Meeting SDK JWT, a domain and two logging settings make up the sample configuration for the Zoom Meeting SDK in React Native, as given by the partner-built Zoom plugin's Meeting SDK setup guide in anthropics/knowledge-work-plugins:

```tsx
config={{
  jwtToken: '<MEETING_SDK_JWT>',
  domain: 'zoom.us',
  enableLog: true,
  logSize: 5,
}}
```

The string `'<MEETING_SDK_JWT>'` is a placeholder for the real token. These four fields form the `config` object that the example passes to `ZoomSDKProvider`, the provider component of `@zoom/meetingsdk-react-native`.